**`recordingStatusUpdate` and `recordingStatusUpdateOne`**

`recordingStatusUpdate` and `recordingStatusUpdateOne` are the two Zoom Video SDK API operations that recover cloud recordings. Both use PUT on a path that ends in `status`. The first recovers a session's recordings, and the second recovers a single recording identified by `{recordingId}`. They sit under the Cloud Recording tag in the partner-built Zoom plugin's endpoint inventory.

```
PUT /videosdk/sessions/{sessionId}/recordings/status
PUT /videosdk/sessions/{sessionId}/recordings/{recordingId}/status
```